Choosing a model or a platform doesn't decide whether Claude can work across languages, because every model has the capability. It can be reached through Microsoft Foundry, Claude Models on Google Cloud (Google managed or Anthropic managed), Claude Platform on AWS, Amazon Bedrock, Amazon Bedrock (bedrock-runtime) or the Claude API, with stable status on all seven. The feature is called multilingual support, and zero-shot tasks, those posed with no worked examples, are a particular strength.